**Configuration Faults and Environment Faults in the Zoom Video SDK: A Comparison**

Several entries in the Zoom plugin's Video SDK troubleshooting reference can be compared by where their possible cause lies. Some trace back to values the application supplies. Others trace back to the device, the browser or the load on the session.

| Symptom | Possible cause | Suggested solution |
|---|---|---|
| "Session not found" | Topic mismatch | Verify that the topic matches exactly |
| "Auth failed" | Invalid SDK credentials | Check the SDK Key and Secret |
| Others can't hear the user | Microphone permission | Request mic permission |
| Echo | Speaker feedback | Use headphones |
| WebRTC issues (web) | Browser incompatibility | Check browser support |
| Performance issues (web) | Too many video streams | Reduce participants or resolution |

The first two rows occur while joining a session, and both are resolved by inspecting values. For "Session not found" the value is the topic, where only an exact match will do. For "Auth failed" the values are the SDK Key and Secret.

The two audio rows involve the participant's device. Being inaudible to others calls for a microphone permission request, whereas echo has a physical remedy, headphones, because the speaker may be feeding back.

The final two rows are listed as web-specific. WebRTC trouble sends the developer to check whether the browser is supported. Performance trouble is handled by lightening the session, with fewer participants or a lower resolution.

The Zoom plugin, a partner-built Claude plugin, presents each of these as a possible cause.